**A console-defined MCP server is missing from the terminal**

An administrator who defines an MCP server centrally and then can't find it in terminal Claude Code is seeing expected behavior, since the Enterprise Admin Console's **Managed MCP servers** list doesn't add servers in the terminal. What does carry over is the entry's **Tool policy**, which governs a plugin-supplied MCP server sharing that name or URL. The default time allowed for any MCP tool call comes from a neighboring field, **MCP tool call timeout**. Both are under **Desktop 3P > Connectors**.